"Endpoint availability by models" is the AWS documentation page that shows which Amazon Bedrock endpoint serves each model. It's useful because Claude is offered on two endpoints with different model sets: `bedrock-mantle`, for the Messages API, and `bedrock-runtime`, for the `InvokeModel` and `Converse` APIs. A model left off the `bedrock-mantle` list may still be on `bedrock-runtime`, as Claude Fable 5.2 and Claude Mythos 5.2 are. The page is at https://docs.aws.amazon.com/bedrock/latest/userguide/models-endpoint-availability.html.